Long conversations may need summarizing several times, but a Claude API request has room for just one summary block: two or more produce a 400 error. Each new round starts from a request whose history opens with the current summary and asks for compaction again. The block that comes back supersedes the previous one and takes the first position on all later requests. This one-block rule governs the `compaction` block of on-demand compaction, available under the beta `compact-2026-09-04` and requested with `"compaction": {"type": "summarize"}`.